**Q: One of my notebook cells throws an error in VS Code. Do I have to copy the code and the error text into Claude Code separately?**

No. The Claude Code VS Code extension has a command called Add Cell to Chat that gathers these pieces for you. It places three things in the prompt box: the notebook cell, the cell's text output or error, and an @-mention (a file reference) of the notebook itself.

Add Cell to Chat needs extension version 2.1.331 or later, so update the extension if you're on an older build. The command has no keyboard shortcut. Most of the extension's commands can be run by name: open the Command Palette with `Cmd+Shift+P` on Mac or `Ctrl+Shift+P` on Windows and Linux, then type "Claude Code".